`cowork_account_settings.json`, found at `local-agent-mode-sessions/.../cowork_account_settings.json` in the application-data directory of Claude Desktop on third-party (3P), records user-level preferences set in the app. Examples are the locale, the memory toggle, and the text entered under **Instructions for Claude**. From Claude Desktop 20.3155.0 onward, the file also stores the name that the user wants Claude to call them. A related file, `local-agent-mode-sessions/.../cowork_profile_photos.json`, holds the profile photo chosen under **Settings > Account**, also in version 20.3155.0 or later.